Record Heartbeat is an endpoint in the beta Environments API of the Claude API. It is a POST request whose path names an environment and one work item inside it:

```
POST /v1/environments/{environment_id}/work/{work_id}/heartbeat
```

The pre-built environment worker that ships in the SDKs and CLI calls this endpoint automatically while it orchestrates sessions with self-hosted sandbox environments. Anthropic documents Record Heartbeat as a reference only, and developers do not need to invoke it directly.